The `User-Agent` header is recommended for integrations built on Claude Platform's legacy Usage and Cost API, which serves usage and cost reports to Claude Console organizations. Setting it helps Anthropic understand usage patterns. An example value gives the application's name, its version and its URL in parentheses:

```text
User-Agent: YourApp/1.0.0 (https://yourapp.com)
```